`stop_reason: budget_reached` marks a pause in a Claude Managed Agents session, and the session can be resumed. It appears when the session's list cost reaches its session budget, the dollar cap on that one session, or passes it by a fraction. Raising the budget makes the session resume. For sessions launched by a deployment, the deployment applies the same budget to each session it starts.